**Our latency-focused app never used thinking. What should the first request to Claude Sonnet 5.6 look like after we migrate?**

Remove the `thinking` field (`Thinking` in the C# and Go SDKs) and start at `low` effort. Claude Sonnet 5.6 always runs with adaptive thinking, and a thinking type of `"disabled"` or `"between_tools"` produces a 400 error at every effort level. In the Python SDK:

```python
client = anthropic.Anthropic()

response = client.messages.create(
    model="claude-sonnet-5-6",
    max_tokens=4096,
    messages=[{"role": "user", "content": "Rewrite this product blurb in a friendlier tone"}],
    output_config={"effort": "low"},
)
```

Set `low` explicitly, because the model's default is `medium`. Also leave room in `max_tokens`, since thinking counts toward it.